Staff at a theatre want to ask Claude about past productions, and the Java developer would sooner describe the archive search with a plain class than manage tool calls and results by hand.

The Claude Java SDK's tool runner (beta) works that way. `@JsonClassDescription` goes on the class, `@JsonPropertyDescription` goes on its fields, and `BetaRunnableTool.of` pairs the class with a lambda that does the work.

```java
@JsonClassDescription("Search documents for relevant information")
static class SearchDocuments {
    @JsonPropertyDescription("Search query")
    public String query;
}

BetaRunnableTool searchDocuments = BetaRunnableTool.of(SearchDocuments.class,
    input -> BetaToolResultBlockParam.Content.ofString(searchArchive(input.query)));

BetaToolRunner runner = client.beta()
    .messages()
    .toolRunner(MessageCreateParams.builder()
        .model(Model.CLAUDE_OPUS_5_6)
        .maxTokens(1024)
        .addUserMessage("When did we last stage The Tempest?")
        .addTool(searchDocuments)
        .build());

for (BetaMessage message : runner) {
    IO.println(message);
}
```

`searchArchive` is the theatre's own method. The tool is registered through `.addTool(...)`, and the for-each loop receives each `BetaMessage` from Claude Opus 5.6.